An internal auditor at a manufacturer is walking through the order of events when an employee submits a prompt to Claude. Her question is precise: could the model start writing its answer while the company's security check is still pending?

In inference hooks, the check comes first. Anthropic announced this inline data loss prevention (DLP) feature for Claude Enterprise in beta on August 5, 2026, and described the sequence as follows. Before the model starts generating, Claude sends the prompt and its surrounding context to the organization's security server. The server returns a verdict, which is either allow or deny. Claude proceeds only once it has a verdict. The auditor can note that the server receives the surrounding context as well as the prompt. She may also want to review the timeouts and failure-policy tolerance, which each organization can customize.